**Per-message effort versus top-level effort under caching (Claude API)**

Per-message effort changes effort partway through a conversation and keeps the cache. Top-level effort behaves differently: it is part of the prompt that is cached, as is `thinking.type`, so editing either one can stop cached content from matching. Both should hold the same value for the whole conversation. When cache hits drop after a settings change, these two settings are the ones to check.